**Shoppers read the output but never type a word**

An online marketplace for secondhand bicycles has Claude write a short condition summary for each listing. Buyers see the summaries, but they have no way to send the model anything. Its developer, linking the Google Cloud project in Anthropic's Verification Portal, assumes that a background job like this is an in-house matter.

The right answer to the portal's question about the account's use is **Customer use**. That option covers any product or service that people outside your business use. It still applies when end users can't prompt the model, and it still applies when the product costs nothing. **Internal use** is for assistants, coding help, or data analysis for you or your team.

The portal can ask this for AWS accounts as well as Google Cloud projects, and correcting a wrong answer later needs Anthropic support.